List Workspace Rate Limits, the Claude API endpoint that lists a workspace's rate limits, has a regional URL on Claude Platform on AWS:

```
https://aws-external-anthropic.$AWS_REGION.api.aws/v1/organizations/workspaces/$WORKSPACE_ID/rate_limits
```

The AWS region sits inside the hostname, between `aws-external-anthropic` and `api.aws`. After the host comes the same path used on `api.anthropic.com`, with `$WORKSPACE_ID` standing for the ID of the workspace to inspect. The method is `GET`.